Printing a trace link right after a Claude Managed Agents (beta) session starts takes two values: the workspace of the API key and the session ID. For a key in the Default workspace, the workspace part is the literal word `default`, and the link is `https://platform.claude.com/workspaces/default/agents/sessions/` plus the ID. For a key elsewhere, the workspace ID fills that position. In Java:

```java
var workspace = "default"; // use your workspace ID if the key is not in the Default workspace
System.out.println("https://platform.claude.com/workspaces/" + workspace
    + "/agents/sessions/" + session.id());
```